**What should `messages` look like once my tool has run?**

*One question, one tool call so far. Claude Messages API. Show me the array.*

It holds three entries in a fixed order: the original `user` question, an `assistant` message whose `content` is the first response's `content`, and a `user` message with the `tool_result` block that reports your tool's output. This array comes from an example with `claude-opus-5-6`, where the first response held a `thinking` block and a `tool_use` block:

```json
"messages": [
  { "role": "user", "content": "What should I pack for Lands End today?" },
  {
    "role": "assistant",
    "content": [
      { "type": "thinking", "thinking": "", "signature": "EosnCkYICxIMMb3L" },
      {
        "type": "tool_use",
        "id": "toolu_01T1x1fJ34qAmk2tNTrN7Up6",
        "name": "get_weather",
        "input": { "city": "San Francisco" }
      }
    ]
  },
  {
    "role": "user",
    "content": [
      {
        "type": "tool_result",
        "tool_use_id": "toolu_01T1x1fJ34qAmk2tNTrN7Up6",
        "content": "Morning fog, then sun. High of 64°F, wind 15 mph."
      }
    ]
  }
]
```